A veteran category manager is near retirement, and her director worries about two things at once: letting software take risky steps unsupervised, and losing what she knows about handling exceptions. Duvo's design, described in Anthropic's case study, touches both. Duvo builds its operations agents on Claude, and in its system high-risk actions require human approval. The person's answer is not discarded afterward. When a human responds, the agent persists that decision, meaning it keeps it for future runs. As these decisions build up over time, the system accumulates the operational judgment that used to exist only in people's heads. Duvo co-founder and CPTO Marek Paris described that knowledge as including which exception to escalate and which to just fix.